**Design note: a ledger of lost reasoning for a Claude API agent**

*Background.* On models with preserved thinking, such as Claude Fable 5.2 and Claude Haiku 5.5, the `signature` of each `thinking` block records the `system` prompt, the `tools` and the messages that came before it. If the application edits any of these and replays the block in `drop_block` mode, the API drops the block and reports it in `input_transformations`.

*Decision 1: the unit is the conversation.* The ledger records only newly dropped blocks, grouped by conversation. A stale block fails on every later request that carries it, so totals of entries per request would overstate the damage.

*Decision 2: the key is the block's content.* Each entry's `path` is looked up in the body that was sent, and the block is keyed by `signature`, or by `data` for a `redacted_thinking` block. Truncation and compaction move blocks to new indexes, so a path key would count one block twice.

```python
def record_new_drops(seen, sent_body, input_transformations, resolve):
    """resolve is our own helper: (body, path) -> block."""
    new = []
    for entry in input_transformations:
        block = resolve(sent_body, entry["path"])
        key = block.get("signature") or block.get("data")
        if key not in seen:  # one set per conversation
            seen.add(key)
            new.append((key, entry["path"]))
    return new
```

*Decision 3: match the probe.* The replay script `drop_block_probe.py` applies the same signature rule and still stores the path. We copy its per-conversation fields: `first_break_turn`, `distinct_dropped_blocks` (how many turns of reasoning were lost) and the patterns seen.

*Decision 4: store the denominator.* Every row also holds the number of thinking blocks replayed. A set of conversations that replays none scores perfectly and demonstrates nothing, so this number is read first on each run. The probe warns when a conversation's maximum replayed-thinking count is zero, and the ledger raises the same flag.